Marcus is an IT administrator at a logistics company whose staff use Claude for Work, while the company's developers call the Anthropic API. He has heard that Anthropic runs automated research interviews with Claude users, and he wants to know whether his colleagues will meet them in their work tools. The tool in question is Anthropic Interviewer, a Claude-powered research survey tool. It runs on the Claude Free, Pro and Max plans. Anthropic Interviewer is not currently available for Anthropic's commercial products, and both Claude for Work and the Anthropic API are named examples of those. Marcus can tell his team that neither product the company uses currently includes it. A colleague with a Free, Pro or Max plan is on a plan where the tool does run.